**Two filter entries for one project**

Getting a complete usage or cost figure for a single project sometimes takes two IDs. That happens after a classic project, the kind that bundles chats, has been upgraded: rows can appear under the original `claude_proj_` ID and under the `chan_` ID that the upgrade created. In Claude Platform's Usage and Cost Analytics API, where reports by project are in beta with the header `analytics-usage-cost-2026-08-24`, send `claude_project_ids[]=claude_proj_...` and also `claude_project_ids[]=chan_...` in a URL. The SDK parameter that takes both IDs is `claude_project_ids`.